What a person already has decides how to begin a Cowork project. With a working folder on the computer, the choice is **Use an existing folder**. With a project built on claude.ai, it is **Import a project**. With nothing yet, **Start from scratch** supplies an empty project and a new folder. All three appear after opening **Projects** in the left navigation and choosing **+**. After naming and briefly describing the project, attach folders and write instructions for every session. Anything forgotten, whether folders, links or projects from Chat, can be attached later in the project's settings.